A district science coordinator is checking a tiered lesson and wants the standard to be stored in its official wording, not as a summary. The `k12-lesson-differentiation` skill, one of the skills included with Claude for Teachers and published in the GitHub repository anthropics/k12-teacher-skills, requires this for science lessons. When the skill writes its `differentiation.json` file, it sets `shared.subject` to `"Science"`. The fields `shared.standard_code` and `shared.standard_text` hold the Performance Expectation (PE), the standard that the science lesson addresses, and they hold it verbatim. The coordinator can therefore compare those two fields directly with the published standard. In the teacher's lesson plan, the PE is quoted verbatim exactly once, in the header, while related standards appear only as a code plus a gist of at most 10 words.